# How Anthropic reviews directory submissions

The directory at claude.ai/directory is Anthropic's catalog of plugins and connectors that people browse inside Claude. Nothing is listed there until Anthropic has checked it, and the check depends on the kind of submission.

**Plugin bundles.** A plugin bundle is a folder in a GitHub repository that packages skills, commands, agents, hooks and MCP server references. Its review recurs: Anthropic checks the bundle before the first listing and again with each new version. Every version goes through automated validation and a security scan.

**MCP connectors.** An MCP connector is one remote MCP server, submitted by its URL. Each connector submission is scanned automatically for policy compliance. The default outcome is approval as a Community connector, and the developer then publishes it.

**Verified review.** Anthropic may escalate a connector listing to Verified review. At that stage a reviewer tests each tool that the connector offers against the connector pre-submission checklist. Escalation is something Anthropic may do, so a developer can't count on it for a given listing.

**Governing documents.** Two documents apply to every listing of either kind: the Anthropic Software Directory Terms and the Software Directory Policy.

**Timing.** Review has no fixed duration. The current state of a submission shows in the developer portal at claude.ai/directory/manage, which is where a developer looks to see how far a submission has progressed.

| | Plugin bundle | MCP connector |
| :- | :- | :- |
| Automated check | Validation and security scan | Policy compliance scan |
| Applies to | Every version | Every submission |
| Subject to the Terms and Policy | Yes | Yes |